Noor administers a shared gateway that sits between hundreds of employees and a unit-conversion server built on the Model Context Protocol (MCP). Everyone gets an identical list of tools, yet the gateway stores a separate copy for each sign-in.

One copy is allowed when the server's reply says so. In the MCP 2026-07-28 schema, the result of `tools/list` is a `ListToolsResult`, and its `cacheScope` field describes who may reuse a cached response:

```json
"cacheScope": "public"
```

This value means the response does not contain user-specific data. Any client or intermediary, such as a shared gateway or a caching proxy, MAY cache it and serve it across authorization contexts, for example to callers holding different access tokens. Noor's gateway can merge its copies for this server. A response marked `"private"` is different, because its cache MUST NOT be shared that way.